Dreams in Claude Managed Agents list two required beta headers: `managed-agents-2026-04-01` and `dreaming-2026-04-21`. A beta header gives access to experimental features and new model capabilities before they become part of the standard API. Dreams are such a feature: they are in research preview, and each one is an asynchronous job that reorganizes an agent's memory store with the help of past session transcripts.